**Q: How can a script grab only the prose part of a Claude Code plugin's settings file and leave the YAML behind?**

Use `awk` to print what follows the second `---`. The plugin-settings skill in Anthropic's plugin-dev toolkit gives this command, with `$FILE` pointing at a settings file such as `.claude/my-plugin.local.md`:

```bash
BODY=$(awk '/^---$/{i++; next} i>=2' "$FILE")
```

A `.local.md` settings file opens with YAML frontmatter between two `---` lines, and the markdown body comes after the closing one. The `awk` program adds one to the counter `i` at each `---` line and moves on with `next`. The condition `i>=2` prints lines only once two markers have passed, so `BODY` receives the markdown body.